**Root-level plugin, vendored tool in a git submodule, directory empty after install. Fix?**

Write a complete path into the submodule in a place Claude Code reads, such as a hook command:

```text
${CLAUDE_PLUGIN_ROOT}/vendor/tool/run.sh
```

Once it sees such a path, Claude Code fetches every submodule in the repository for that plugin.

The reason is that Claude Code, when cloning a plugin marketplace, fetches only submodules holding plugin files. For a plugin at the marketplace root, it decides from the paths in the plugin's configuration and the text of its files, and it can't detect a path that a script constructs at runtime. Versions before v2.1.295 fetched all submodules, so the directory was populated there.